**Seeing exactly what Claude Code changed before you commit**

Suppose Claude Code has finished a task and you want to know which lines it took out and which it put in, one file at a time, while the work is still uncommitted. You may also want to see which of Claude's turns in the conversation made a given edit. An interactive viewer inside Claude Code covers both needs, and the command that opens it is:

```
/diff
```